Luis often thinks of a quick question while Claude is busy in his codebase, and he used to hold it until the work finished. He also wished he could put one session on his second monitor. His employer runs Claude Desktop as a third-party (3P) deployment.

Claude Desktop v19.56994.1 (2026-12-22) improved the Code tab on both counts. When a message is sent while Claude works, Claude briefly answers it. Luis can ask right away, but each such message adds one model call, so five quick questions mean five extra calls.

The release also let a session open in a window of its own. That window has its own sidebar and split view, so Luis can move the session to the other monitor and keep the main window for different work.